`test_raw_recording()` is the runtime capability test in the Meeting SDK Linux scenarios guide of the Zoom plugin (anthropics/knowledge-work-plugins). It obtains the recording controller through `meeting_service->GetMeetingRecordingController()` and returns true only when two conditions hold: the controller is non-null, and `CanStartRawRecording()` returns `SDKERR_SUCCESS`. Raw recording is what enables a bot's access to raw meeting data.

```cpp
// Runtime capability testing
bool test_raw_recording() {
    auto* ctrl = meeting_service->GetMeetingRecordingController();
    return ctrl && ctrl->CanStartRawRecording() == SDKERR_SUCCESS;
}
```